**Is there one knob for how hard all my Claude Code subagents work? Would it also cover agent team teammates?**

`CLAUDE_CODE_SUBAGENT_EFFORT` sets the default effort level for subagents and for workflow agents. It accepts `low`, `medium`, `high`, `xhigh`, or `max`:

```bash
export CLAUDE_CODE_SUBAGENT_EFFORT=medium
claude
```

Teammates are not covered, though. The variable doesn't apply to teammates, forks, or forked skills, so don't expect it to change the effort level of any of those. Its reach is subagents and workflow agents only. You need Claude Code v2.1.315 or later to use it.